Malik maintains two hand-written scrape configs, one for the pods that execute Claude Code sessions and one for the pod that launches them. His cluster already runs Prometheus Operator.

In a Claude Code self-hosted environment, in public beta on Team and Enterprise plans, a single `PodMonitor` covers both the runner and the orchestrator. It selects pods by label and scrapes their named `health` port:

```yaml
apiVersion: monitoring.coreos.com/v1
kind: PodMonitor
metadata:
  name: claude-code-self-hosted-runner
  namespace: monitoring
spec:
  namespaceSelector:
    matchNames:
      - claude-runners
  selector:
    matchExpressions:
      - key: app.kubernetes.io/part-of
        operator: In
        values: [claude-code-self-hosted-runner]
  podMetricsEndpoints:
    - port: health
      path: /metrics
      interval: 30s
```

Malik has to adjust the namespaces to match his deployment. On-demand runner Jobs and orchestrator pods are matched only when he labels them `app.kubernetes.io/part-of: claude-code-self-hosted-runner` and gives them a containerPort named `health`. Both processes serve `/metrics` on `--health-port`, which defaults to 8080.